`anthropic-version` is the header that a List Plugin Marketplaces request in the Claude API must send whenever it leaves out the beta header. That beta header, `anthropic-beta: ce-plugins-2026-09-01`, is accepted but not required. The call below omits it and sends `anthropic-version: 2026-10-21`:

```bash
curl https://api.anthropic.com/v1/organizations/plugin_marketplaces \
    -H 'anthropic-version: 2026-10-21' \
    -H "Authorization: Bearer $ANTHROPIC_API_KEY"
```

As part of the Plugins API, the endpoint is open only to Claude Enterprise organizations. It is closed to Claude Platform (Claude Console) organizations and to organizations with HIPAA readiness enabled.